# Questions and Answers: Tenant Readiness in Claude for Government

**Users in one of my organizations can't use Claude. Where do I start?**
Start at the **Readiness** page in the Claude for Government tenant admin portal. It is built for tenant administrators who are setting up a deployment or tracking down why users in any organization are unable to use Claude. It lists what is blocking the organizations and says where each item is resolved.

**Do I have to clear "Set up SCIM provisioning"?**
No. The check tells you that no directory is connected, and connecting one is optional. A tenant administrator who wants one sets it up under **SCIM provisioning**.

**Why does the Seats page give me nothing to hand out on Anthropic-managed tiers?**
See whether **Configure the seat pool** is unfinished. When no billing account has a seat pool, the **Seats** page has no seats on Anthropic-managed tiers to distribute. Anthropic configures the pool.

**Can anyone get a seat before the pool is configured?**
Yes. An organization can create its own self-managed seat tiers and give its users seats on those.

**What does "Review sign-in failures" want from me?**
It reports that people tried to sign in and were turned away. Go to **Unplaced users** to clear it.

**If I expand an organization's row and click a button, which organization changes?**
The one whose row you expanded. In a tenant with more than one active organization, expanding a row loads that organization's whole checklist inline, with the same steps as the organization Readiness page. Its buttons don't act on the organization you are currently viewing in the organization admin portal.